Screenwriters using a script-development app can change models from a dropdown in the middle of a story session. The developer wants to know which changes let the next model see the plot reasoning built up so far.

That reasoning travels in thinking blocks, and on the Messages API their portability depends on direction:

- Claude Opus 5.5 to Claude Fable 5.2: kept.
- Claude Fable 5.2 to Claude Opus 5.6: kept.
- Claude Opus 5.6 to Claude Fable 5.2: dropped.
- Claude Fable 5.2 to Claude Opus 5.5: dropped.

The third case is easy to miss. Claude Fable 5.2 can't read Claude Opus 5.6's thinking blocks, and the API discards them without raising an error. A session on `claude-opus-5-6` that depends on its earlier reasoning should therefore be finished on `claude-opus-5-6`. The app can offer `claude-fable-5-2` for new scripts instead.